**Storage responses that end a Claude upload early**

Answering an upload with a redirect, replying before the entire file has arrived, or replying too slowly can each halt a transfer from Claude partway. On timing, storage has 60 seconds to respond after an upload's last byte, and those seconds also count toward the overall time to receive the upload. Review your storage's response for these faults whenever the file reached storage but the MCP server never got the second call of the experimental file transfer.